Okta service application identities can be federated to the Claude API. The mechanism is Workload Identity Federation (WIF), the Claude Platform feature that authenticates workloads using short-lived identity tokens from a developer's own identity provider. In this arrangement Okta fills the identity provider role, and the identity being federated is that of an Okta service application.